`/portfolio-status`, a skill in Anthropic's litigation-legal plugin, applies two separate anomaly rules to conflicts checks on a matter:

- Conflicts unresolved: `conflicts.status in [pending, not-run]` and `status != closed`
- Conflicts override active: `conflicts.override.by != null`

The first catches non-closed matters whose conflicts check is pending or has not been run. The second catches matters where the check was bypassed. The override flag never auto-clears and remains until it is cleared manually.